Server-side `fallbacks` might not be tried on a Claude Opus 5.6 or Claude Sonnet 5.6 message thread. On those threads, the API might skip the fallback models, raise no error and return the refusal. Message threads are a beta Messages API feature (header `message-threads-2026-08-12`) enabled by the `thread` request field. To have the fallback models tried, send the full conversation without a thread. If a tool runner uses a thread, turn the thread off there.